**Tomorrow I present results from an eval of our Claude API summarizer. Which number goes on the slide: the total our tooling prints?**

Use a number you have recomputed yourself. Open the raw rows, take the per-case `grade` values, and work out the headline score from them before you report it. An aggregate field written by the harness should not be trusted on its own, because the aggregation step can mix up a mean with a sum, or per-rep figures with per-case figures (a rep is one repeated run of a case). If your calculation and the printed total disagree, track down the cause before anyone sees either figure.